Effective human-AI collaboration has a human side and a machine side, and each has its own course. Delegation, Description, Discernment and Diligence (the 4D Framework) are the human competencies taught in "AI Fluency: Framework & Foundations". The machine properties behind those competencies are taught separately. Either course can come first, though people who finished AI Fluency will recognize where each property connects to the 4Ds when they take its Claude Academy companion, "AI capabilities and limitations".